**Pods Ready, logs fine. My checklist for Claude Enterprise MCP tunnel changes stops there. Missing a step?**

One more belongs on it: test the tunnel with a tool call after the change is deployed. That applies to every deployment method, whether Helm, Argo CD, `kubectl apply`, Kustomize or Docker Compose. It comes after the rollout checks, which are all new pods Ready and no old pods left on Kubernetes, or `mcp-proxy listening` and `relay authenticated` with no `at capacity` line in the Docker Compose logs.

There is one exception. If you deployed the change as a step of another procedure, such as an upgrade to a new release that sent you to the deployment steps, this test isn't called for at that point.